`data/tls.crt` is the server certificate file in the deployment directory of a Docker Compose install of the Claude Enterprise MCP tunnel stack. From that directory, print its end date:

```bash
sudo openssl x509 -in data/tls.crt -noout -enddate
```

Repeat the command on every host. Only the first host renews, and added hosts depend on you copying the new certificate to them. This check is meant for installs that use a setup token or your own certificate authority (CA).